**Timeouts for the shell tool and for a single MCP server (Claude Desktop on 3P)**

In a third-party (3P) Claude Desktop deployment, the shell tool in the Claude tab is allowed 600 seconds at most. If the managed key `mcpToolTimeoutSec`, the per-call timeout for MCP tool calls, holds a smaller number, that number becomes the shell tool's limit, so a value of 300 caps it at 300 seconds. An administrator who wants a timeout for just one MCP (Model Context Protocol) server adds `toolTimeoutSec` to that server's entry.